**After opting into the mid-conversation tool changes beta, do I still have to update `tools[]` to match?**

*I planned to delete the entry and send the removal block too, to keep things consistent.*

Leave `tools[]` alone; editing it invalidates the prompt cache that this Claude API beta preserves. The change lives in the history instead. Append a system-role message to `messages[]` whose content holds a `tool_addition` or `tool_removal` block. In Python:

```python
messages.append({"role": "system", "content": [
    {"type": "tool_removal", "tool": {"type": "tool_reference", "name": "get_weather"}},
]})
```

A removal message must be last in `messages` or sit directly before an assistant message. Send the beta header `inline-tools-2026-09-15` or `mid-conversation-tool-changes-2026-07-01` (the only one on Bedrock Mantle and Vertex), and use a supported model such as Claude Fable 5.2. Claude Sonnet 5 is not supported.